**Knowing a chat sync source came from GitHub is nice, but I'd like to see which repo it was. Is that in the Claude Compliance API activity feed anywhere?**

It can be, in `resource_descriptor`. Both `claude_chat_sync_source_created` and `claude_chat_sync_source_updated` activities from `GET /v1/compliance/activities` may carry this field, a short identifier for the external resource whose form depends on the provider. For GitHub it looks like `owner/repo`, and for Google Drive it is a file ID. On the created activity it identifies the resource that was connected; on the updated activity it identifies the resource as it stands after the update. The field is optional and can be `null`, so it won't always be there.

```json
{
  "type": "claude_chat_sync_source_updated",
  "provider": "github",
  "resource_descriptor": "owner/repo"
}
```